**The Kubernetes setup for self-hosted Claude Managed Agents keeps mentioning gVisor and Kata. I figured they were performance add-ons. What are they for?**

Their role in this deployment is separation. gVisor and Kata are sandboxed runtimes, and self-hosted Claude Managed Agents uses one of them on Kubernetes to keep the commands that agents run apart from the node's kernel. Without either, sandboxes run under `runc`, the standard container runtime, as ordinary containers that share the kernel with the node. That sharing means a kernel flaw can hand an agent control of the node and every pod on it. Anthropic recommends gVisor or Kata, and `runc` is for nodes that can run neither.